Taste in slides and structure in spreadsheets are two areas where Anthropic's case study on Box credits pre-built skills. Generating PowerPoint files relies on judgment that is difficult to specify; Box's Darryl Sladden says such files "have a lot of taste" and that what he values most is the trained-in "designer's mind." Spreadsheet analysis benefits from a file's full structure instead of only the text that retrieval-augmented generation (RAG) extracts. With Claude's skills, that full structure is what the Box Agent works from.